**Q: We have a negotiated discount with Anthropic. I believe a deployment's budget, as shown in Terraform, is still measured against list price. Can you confirm?**

Confirmed. In the `anthropic_beta_deployments` data source of the Anthropic Terraform provider, a deployment's `budget` is a spend ceiling stamped onto each session created from that Claude Managed Agents deployment. It is absent when no budget is set. Inside it, `limit.max_list_cost` is the maximum list cost the session may accrue. List price is used regardless of any negotiated discount, so the cap fires at or before the point where the actual charge reaches it. The value holds an `amount` in minor units of the currency (cents for USD) and a `currency` code.